**Resolution: whether an eval can see the effect at all**

An eval is a set of test cases plus a grader, used to decide which Claude model, prompt or configuration is better. Its task design, harness, metrics and grader can all be correct while the eval remains useless for a particular decision. The missing property is resolution, meaning the ability to tell the effect being sought apart from random variation.

Resolution is expressed through the noise floor. With n cases each run R times (R reps), the noise floor on the target metric is the half-width of the paired-difference 95% confidence interval at the current n × R. It comes from the baseline run, using the number of reps that run really had.

When the metric is a pass rate, the noise floor is roughly `1/sqrt(n·R)`. An eval of 25 cases with 2 reps has a floor of about ±14 points, and one of 100 cases with 2 reps has a floor of about ±7 points.

The floor becomes meaningful when it is set beside two other quantities. The first is headroom, which is the ceiling minus the baseline score. The second is the smallest improvement that the team would actually ship on. A noise floor larger than either of these means that the eval cannot support the decision and needs more signal.

This check belongs at two moments: before the first full pass, and again before round 1 of a hillclimb, the iterative process of changing a system and re-scoring it. The expensive alternative is to learn about the problem after several paid rounds have already run.